**A Claude plan chat won't continue on a Console API key**

*Question:* I started a conversation signed in with my Claude plan, then switched to a Console API key. Now Claude Code stops instead of continuing the chat. How do I get past this?

*Answer:* The stop is deliberate. Claude Code 2.1.348 (December 15, 2026) changed VS Code and `claude -p` to halt before a Claude plan's chat continues on a Console API key. How you proceed depends on where you are working. In VS Code, run `/fork`. With `claude -p`, you have two choices: pass `--fork-session`, or pass `--allow-account-switch`. Either flag lets the `claude -p` run go on.